**"Limit reached" on a company seat**

Halfway through an afternoon of mobile app work, Ines gets a message in Claude Code that reads "limit reached, resets at" followed by a time. She worries that she has run up a charge, and wonders whether she should have been counting her usage all day.

Ines signed in with a Claude Enterprise seat, which can be done through Claude Desktop or by running `/login` in the terminal. That sign-in gives her a pool of usage that is included in her organization's plan. The pool resets on a rolling window, and the message is what running out looks like: it names the time at which the reset happens.

Enterprise seat users of Claude Code generally have no need to think about tokens, the units in which usage is counted, until they reach a limit like this one.